**Four mistakes when adding `cache_control` inside a tool runner loop**

The Python and TypeScript tool runners (beta) in Anthropic's SDKs let a loop edit tool results before Claude sees them, for example to turn on prompt caching. These errors come up when writing that edit.

**1. Asking for results on every turn.** Only a message whose stop reason is `tool_use` has tools to answer. Python code starts each iteration with `tool_response = None` and calls `runner.generate_tool_call_response()` only if `message.stop_reason == "tool_use"`. TypeScript uses `null` in the other case.

**2. Leaving out `append_messages` in Python.** The call that stops the runner from auto-appending the original result is `runner.append_messages(message, tool_response)`, and it takes the assistant message as well as the edited response:

```python
for message in runner:
    tool_response = None
    if message.stop_reason == "tool_use":
        tool_response = runner.generate_tool_call_response()
    if tool_response is not None:
        for block in tool_response["content"]:
            if block["type"] == "tool_result":
                block["cache_control"] = {"type": "ephemeral"}
        runner.append_messages(message, tool_response)
```

Here `tool_response` is a dict holding `"role": "user"` and a `"content"` list.

**3. Carrying that habit into TypeScript.** `await runner.generateToolResponse()` hands back the runner's cached tool response. Mutating it is sufficient, because the runner appends the assistant message and the changed response itself. No `pushMessages` call is needed.

**4. Iterating TypeScript content without checking its type.** Confirm that `content` is not a string before looping, and touch only `tool_result` blocks:

```typescript
for await (const message of runner) {
  const results =
    message.stop_reason === "tool_use" ? await runner.generateToolResponse() : null;
  if (results && typeof results.content !== "string") {
    for (const block of results.content) {
      if (block.type === "tool_result") {
        block.cache_control = { type: "ephemeral" };
      }
    }
  }
}
```